**I called `versions.retrieve` on one of our organization's plugins and got a `PluginVersion` object. How do I get the actual content of that version?**

Switch to `download`. In the Anthropic Python SDK, `client.organization.plugins.versions.download(version, *, plugin_id, **params)` fetches a plugin version's content:

```python
content = client.organization.plugins.versions.download(
    version,
    plugin_id=plugin_id,
)
```

The request is GET /v1/organizations/plugins/{plugin_id}/versions/{version}/content, so the URL ends in `/content` even though the method is named `download`. The return value is a `BinaryAPIResponse`, a binary response, in place of the `PluginVersion` you got from `retrieve`. Pass `version` positionally and `plugin_id` by name, because the `*` in the signature makes `plugin_id` keyword-only.